**I'd like a history of which capabilities were granted to our workspaces and roles, and when they were taken away again. What should I pull from the compliance feed?**

Pull two activity types from `GET /v1/compliance/activities`: `org_capability_grant_added` and `org_capability_grant_removed`. The first records that a capability grant was added, the second that one was removed. The target, called the principal, can be a workspace, a role, or a cloud account linked in the Verification Portal.

Both records share three fields. `grant_type` is a string naming the type of capability grant involved. `principal_id` identifies the principal that gained or lost the grant, and `principal_type` says what kind of principal it is. The optional `created_at` field is available for ordering the history.